Four workspaces mean four separate checks when a team on Claude Platform on AWS wants to confirm that access to its data by Anthropic personnel is being recorded. The recording is enabled workspace by workspace, one at a time, and is limited to the data within its coverage. That recording feature is Access Transparency, and the per-workspace rule applies to Enterprise Frontier Safeguards (EFS, in beta) on Claude Platform on AWS.